Two token numbers matter for MCP tool output in Claude Code. At 10,000 tokens, the transcript viewer starts showing a warning, and that threshold is fixed. At 25,000 tokens, output reaches the default maximum, which you can adjust for tools that don't declare a limit of their own. To raise it to 50,000, for instance, export the new value in the shell and then run `claude`. The variable to export is `MAX_MCP_OUTPUT_TOKENS`, as in `export MAX_MCP_OUTPUT_TOKENS=50000`.